**Quick check: rule `audience` for a v2.0 Entra token, is it my managed identity's client ID?**

No. Use the client ID of the app registration you created in your Microsoft Entra tenant to represent the Claude API audience. In Workload Identity Federation, the Anthropic federation rule decides which tokens can be exchanged, and its `audience` must equal the token's `aud` claim exactly. For v2.0 Entra tokens, `aud` holds that registration's client ID:

```json
"match": {
  "audience": "<APP_ID>",
  "claims": {
    "oid": "9f8e7d6c-1a2b-3c4d-5e6f-...",
    "tid": "<TENANT_ID>"
  }
}
```

In this rule the managed identity is matched by its object ID in `oid`. To avoid guessing, decode a real token and copy its `aud` value into the rule.